Older bot pull requests can stay untouched after a configuration change on github.com. Say a bot's pull request predates the moment the bot was added to the `steward:` block in `.claude/skills/steward/SKILL.md`, or the moment the repository's **Steward** setting became **On**. With no push, reopen, or ready-for-review change since then, Claude Code's PR Steward doesn't pick it up on its own. A new push from the bot reruns the checks, and a `@claude steward` comment is the other option.